A one-year ceiling applies to the interim leadership of the working group that stewards governance for the Model Context Protocol (MCP), and the clock runs from the approval date logged in the Changelog of that group's charter. The person holding the interim seat in this Governance Working Group is Sarah Novotny (@sarahnovotny), listed as Independent with a contract at Anthropic. Sponsorship of the group comes from David Soria Parra (@dsp-ant).